**Switching off OpenTelemetry for a single Anthropic TypeScript client**

*My app registers a global OpenTelemetry tracer provider, so my Anthropic TypeScript SDK calls get traced. One background job floods my console with spans, though. Do I have to remove the global provider to silence it?*

Leave the provider alone. The Anthropic TypeScript SDK lets you disable OpenTelemetry per client by setting the `openTelemetry` constructor option to `false`. Give the noisy job its own client:

```typescript
import Anthropic from "@anthropic-ai/sdk";

const client = new Anthropic();
const quietClient = new Anthropic({ openTelemetry: false });
```

OpenTelemetry is off for `quietClient`, so route the background job's Claude calls through it. The plain `client` is built without that option and continues to produce spans through the tracer provider you registered globally.